# Briefing: What the Early Reachability Audit Delivers

**Subject.** The Early Reachability Audit, a stage of the attack-surface-analysis skill in the Claude Security plugin for Claude Code. A code path is "early" when it can be reached before authentication, without victim interaction, or before the protocol transition that should gate it.

**The assignment.** Claude is told to recover the authentication boundary and the protocol state machine from the code, then compare the message ordering the code implements with the ordering that is required. Every reachability claim must be proven with a recorded trace. The result is a ranked audit inventory that separates intended early reachability from unintended.

**Limits.** This is not a bug-hunting stage. Individual vulnerabilities that turn up are a byproduct rather than the goal. Claude is also instructed never to reach out to the internet for any reason.

**Inventory versus findings.** The inventory lists sensitive or complex code that sits early. Findings are the smaller subset where being early is wrong:

- items classified unintended-early on any boundary;
- state-ordering gaps, where input is processed before the transition that is supposed to gate it;
- boundary bookkeeping defects, such as a mechanism that authenticates without recording the crossing, or state shared across connections before identity.

A defect that matches no named shape is recorded under its own description and is never forced into one. When a transition is cheap for an attacker to drive, the gap becomes more reachable; it does not become less of a gap.

**What readers should not expect.** The stage supplies no gates and no patches. A large part of what it maps is code that is used, has to remain early-reachable, and can be audited but not relocated, so the inventory's job is to direct that audit effort.